**Q: Caching, effort, fast mode, model choice: there are too many latency options on the Claude API to test every mix. How do I narrow it down?**

Sort first, then test only the shortlist. The Claude Cookbook's Latency Optimization guide (November 2, 2026) puts each lever into one of three groups: no negative impact on cost or accuracy, doesn't fit the use case, or needs further testing. It then runs every combination of the shortlist, and each product picks the fastest setting that clears its quality bar.

"Fastest" depends on the product. The guide's phone line is judged on p90 (90th percentile) time to first token (TTFT), the wait for any response. Its chat agent is judged on p50 (median) time to last token (TTLT), the wait for the entire final response.